`eager_input_streaming: true` normally makes the Claude API stream a tool's input without buffering or validating it, but a model-specific exception applies. When the model is Claude Opus 5.6 or Claude Sonnet 5.6 and the same tool also sets `strict: true`, the input is still checked. A client in that configuration can receive the tool's whole input at once at the end.